# Design note: what the MCP Inspector keeps out of call latency and error rate

An MCP Inspector load summary separates the cost of opening sessions from the cost of making calls. The two multi-session modes, both limited to HTTP and SSE, apply this separation in slightly different ways.

**Kept sessions (`--load-connections`).** Every connection is established before timing begins, so call latency contains no setup. Connect times go to `connections.connectMs`. A connection that fails to open is tallied in the `connections` block, whose fields are `requested`, `opened`, `failed`, `connectMs` and `errorMessages`. It is never added to `errors` or `errorRate`, and the run proceeds on whichever connections opened.

**Recycled sessions (`--load-churn`).** Workers reconnect throughout the run, and connecting is still left out of call latency. A separate `churn` block reports `opened`, `failed`, `closeFailed`, `connectMs` including the handshake, and the connect `errorMessages`. Two details differ from kept sessions:

- In open loop, a call's clock starts at its scheduled time, so the connect is part of that call's latency.
- A failed session open is not a call error, but it counts toward the early stop. A server that refuses every session ends the run in about a second.

**Baseline comparison.** `--load-baseline` compares a run with a saved summary on four figures. Three use relative change: p50 and p99 latency of the successful calls, and `okThroughput`, the successful calls per second. The fourth, the error rate, uses percentage points, since a healthy baseline is usually at `0` and a relative change from `0` would be infinite. Failed opens are recorded in the `connections` or `churn` block rather than as call errors, so check those blocks directly.